**Size cap on MCP structured results (TypeScript Agent SDK)**

1,048,576 characters of serialized JSON is the most `structuredContent` an MCP tool can normally deliver on `tool_use_result` under Claude Code v2.1.287 or later. A higher ceiling, 8,388,608 characters, covers tools that declare an MCP Apps `ui://` resource in their `tools/list` entry; it starts with v2.1.295, and earlier versions don't cap those tools. In-process SDK server tools have no cap and pass the full object. When a payload exceeds its limit, Claude Code leaves it off the `SDKUserMessage`'s `tool_use_result` and sets this flag in its place:

```typescript
structuredContentOmitted: true
```